**Quick one: audit of all currently banned or restricted user profiles on the Claude API. Which filter, and when am I done paging?**

List your user profiles with both of these filter values:

```
enforcement_status[]=restricted
enforcement_status[]=banned
```

Together they cover the profiles that have an open enforcement action, which is a restriction or ban opened by Anthropic.

You're finished only when `next_page` is `null`. Page size is not a reliable signal: a response can hold fewer profiles than `limit`, or be completely empty, while more results remain further on. An audit that quits at the first short page can miss profiles.

The filter returns a `400` if the request's `anthropic-beta` header has `user-profiles-2026-09-04` or an earlier user profiles beta, so leave those out.